Before any customer has signed up, an engineer at a company that will pass Claude API access on to research labs needs someone to charge for trial calls. Anthropic has told the company that every model request must be billed to a customer. Can it stand in as its own customer?

It can, for as long as the app's status allows. In Linked billing, a beta feature of Claude Platform OAuth, an organization *limited to billing customers* can bill a user profile linked to the organization that owns the OAuth app while the app's status is **Testing**. The engineer creates a profile whose `access_type` is `passthrough`, links the company's own organization to it, and sends requests with `bill_to` set to `user_profile`.

With any other app status, the Claude API refuses those requests with `linked_billing_required`, so smoke tests built on that profile stop working once the app leaves **Testing**.